Claude Code 0.2.41, dated April 2, 2025, changed how the app handled the startup of MCP (Model Context Protocol) servers. From that release, MCP server startup no longer blocked the app from starting up, so launching Claude Code did not have to wait on those servers. Version 0.2.41 carried one other change, the `MCP_TIMEOUT` environment variable for configuring the MCP server startup timeout.